**The `claude-plugins-official` marketplace in Claude Code**

`claude-plugins-official` is the official plugin marketplace for Claude Code. Claude Code registers it the first time a developer starts an interactive terminal session. It downloads the catalog from `downloads.claude.ai` and, if that download fails, clones it from `github.com`. In a Claude apps gateway deployment these requests don't pass through the gateway, since Claude Code fetches plugin marketplaces directly from each developer's machine.